A logistics company runs its route-planning assistant on AWS, its warehouse chatbot on Google Cloud, and its invoice reader on Azure. All three call Claude. The platform engineer wants an Anthropic program that the company is approved for to apply in each place, and wonders what she has to register.

Linked cloud accounts on Claude Platform fit this need. A linked cloud account is a cloud account that an organization has proved it administers, so that its Anthropic programs can apply there. It comes in three kinds: an AWS account, a Google Cloud project, or an Azure subscription. Each kind covers its own set of Claude platforms inside that account, so the AWS link does nothing for the warehouse chatbot. She enters each ID in the Verification Portal, where organizations request Anthropic's programs, and an admin of each account runs a short setup in that cloud.